An engineering manager at an accounting software firm keeps a list of which AI models each internal prototype depends on. One of his developers has set up the chat-and-charts demo for financial data from Anthropic's claude-quickstarts repository, and he needs to fill in its row.

The entry should name two models. The Claude Financial Data Analyst, a Next.js application for analyzing financial data through chat with interactive visualizations, has its data analysis powered by Claude Haiku 4.5 and Claude Sonnet 5.5. The project's README lists this under the feature it calls "Intelligent Data Analysis". Since both models appear there, recording only one would leave the list incomplete. For his row, the manager writes the project name, its folder `financial-data-analyst`, and the pair Claude Haiku 4.5 and Claude Sonnet 5.5.